**The `models:` block with a `foundry` upstream**

The `models:` block in `gateway.yaml` holds a Claude apps gateway's admin-curated model list and per-upstream IDs. It is needed when an upstream uses `provider: foundry`, because Microsoft Foundry identifies models by deployment names that an administrator chooses, not by canonical model IDs. Add the block and map each canonical model ID to the name of your deployment.